Listing, inspecting and modifying an organization's API keys are the three operations that the Anthropic Python SDK's method reference offers for them; creating or deleting a key is not among the listed methods. A listing uses GET /v1/organizations/api_keys and yields `SyncPage[APIKey]`. Inspecting a single key uses GET /v1/organizations/api_keys/{api_key_id}, while modifying it uses POST /v1/organizations/api_keys/{api_key_id}, and either one yields an `APIKey`. These operations are `list`, `retrieve` and `update` on `client.organization.api_keys`.

```python
# client: SDK client; params: request parameters
keys = client.organization.api_keys.list(**params)                   # SyncPage[APIKey]
changed = client.organization.api_keys.update(api_key_id, **params)  # APIKey
```